**Specification: client states for a message thread**

This spec covers a client for message threads (Claude Messages API, beta header `message-threads-2026-08-12`). A create request stores the conversation on the server, and a continue request extends it from the previous response `id`. The client always keeps its own copy of the conversation.

**CONTINUING.** A continue request is streaming. If `message_stop` arrives, return to idle. If the stream breaks first, move to RESENDING; with a strict tool or a JSON output format, go to REPLAYING instead. On a 404 whose `error.details.error_code` is `thread_not_found`, move to REPLAYING.

**RESENDING.** Send the same continue request once more. An error of `thread_already_continued` or `thread_continue_in_flight` moves the client to REPLAYING. Such a rejection is possible because the connection can fail while the server is still generating, or after the server has saved the response. The SDK thread helper doesn't perform this resend.

**REPLAYING.** Build a new create request from the client's exact copy, which is safe to send. Include `system` and `tools`. Drop any response that stopped with `schema_enforcement_failed`. Strip `cache_control` breakpoints from earlier messages; if the client places message breakpoints itself, leave one on the last block, which keeps the request within the limit of 4. Continue from the `id` that this request returns.

**Entry conditions for `thread_not_found`.** Expiry of the thread is one. Others come from the previous response:

- A fallback model wrote it.
- It contains a `compaction` block.
- It is still generating.
- The API served it without storing it, as happens with a response that ends in a tool call cut off by `max_tokens`.